An intern at a board game publisher copies the category out of each Claude reply by hand and pastes it into the help desk, because the label sits somewhere inside a paragraph of text. The developer wants code to do that step.

The fix is in the prompt: have Claude wrap each part of its answer in its own XML tags, as Anthropic's example ticket routing prompt does with `<summary>` and `<intent>`. Regular expressions can then pull out each part independently. In Python, with the reply text from the Claude API stored in `summary_and_intent`:

```python
import re

summary_match = re.search(r"<summary>(.*?)</summary>", summary_and_intent, re.DOTALL)
summary = summary_match.group(1).strip() if summary_match else ""

intent_match = re.search(r"<intent>(.*?)</intent>", summary_and_intent, re.DOTALL)
intent = intent_match.group(1).strip() if intent_match else ""
```

Once separated, the values can be used one at a time. For instance, `intent` by itself can decide who receives the ticket.